**Tools and `toolRunner` helpers in the TypeScript Vertex SDK**

`toolRunner` helpers became supported in the client of the Anthropic TypeScript Vertex SDK in version 0.14.0, released on 2025-09-17. Support for tools themselves was older: this TypeScript package for Google Vertex had added it in version 0.4.0 on 2024-05-30. The two features therefore have separate starting versions.